`vendor-ai-review`, a skill in Anthropic's claude-for-legal repository for checking vendor AI terms, notes that acceptable use policies (AUPs) flip the frame of a review. An AUP tells the customer what it can't do, and it doesn't tell the customer what the vendor can do. The skill warns against letting a clean AUP review substitute for reading the data use and liability terms.